**Decision guide: tool, resource or prompt for your MCP server?**

Every piece of functionality in a Model Context Protocol (MCP) server has to be exposed as one of three primitives: a tool, a resource or a prompt. Take each feature on your list and ask who needs to control it. The three questions below turn that into a choice.

**1. Are you extending what Claude can do?**
Build a tool. Tools are functions that serve the model, and they are the right primitive when the goal is to give Claude an additional capability.

**2. Are you getting data into your app or its UI?**
Build a resource. Resources serve the application. Typical cases include:

- filling the autocomplete options in an input field
- fetching documents so that a file picker can display them
- attaching context to a message before it is sent to Claude

**3. Are you offering users a ready-made workflow?**
Build a prompt. Prompts serve the people using the app, and they fit when you have a predefined workflow that users should be able to reach easily.

Suppose you are planning a chat app for working with documents and have three features in mind. Claude should be able to run code while it answers, which extends its capabilities and points to a tool. The input box should suggest document names as the user types, which is data for the UI and points to a resource. Users should have a one-step way to begin a standard writing routine, which is a predefined workflow and points to a prompt.

These questions are high-level guidelines, so apply them to the details of your own use case.